**Release 0.20.0 of self-hosted Claude Managed Agents: who upgrades**

Release 0.20.0 is the upgrade target for every self-hosted Claude Managed Agents deployment that runs an earlier release. The upgrade is direct, so the intermediate releases don't need to be installed first. To learn which release a deployment runs, look at the name of the archive that it was installed from, which contains the release number. Any number lower than 0.20.0 means the deployment should be upgraded.